After you start an Outcome (a graded deliverable) in the Claude Managed Agents beta from Python, the response gives you two identifiers. The one beginning with `outc_` is the `outcome_id`, and the one beginning with `sevt_` is the `id` of the `user.define_outcome` event that you sent. Next to them appear `processed_at` and the `description`, `rubric` and `max_iterations` values. All of these fields sit on a `BetaManagedAgentsUserDefineOutcomeEvent`, found in the `data` of the returned `BetaManagedAgentsSendSessionEvents` object.